**An error page with no callback (Claude Platform OAuth, beta)**

Sometimes a person sees an error page on `auth.claude.com` and the browser never comes back to your app. One cause is a stale reference to the pushed authorization request, the step in which your back end sends the authorization parameters to `https://auth.claude.com/v1/oauth/par`. Recovery means sending a fresh request to that endpoint and restarting the flow. The stale item is the `request_uri`, which produces this behavior when it is past its lifetime or was already used.